Fast mode in Claude Code is available on four of the seven providers. With a Claude subscription it is available, and on Team and Enterprise plans it is Owner-enabled. On the Anthropic Console it is available, though Opus 5 needs provisioning. Google Cloud (Anthropic managed) and Google Cloud (Google managed) both offer it with conditions. Amazon Bedrock, Claude Platform on AWS, and Microsoft Foundry do not have fast mode.